**Q: What comes bundled with the Tournament Bracket Maker plugin for Claude, and does any part of it connect to an outside address?**

Its listing in the Claude marketplace shows two items under "What's included." The first is Pagespool for Graphviz, and this is the part with a stated connection: it connects to `api.pagespool.com`. The second is named `tournament-bracket-maker`, and it is described as being for use when someone organizes a tournament, cup, playoff or game night and wants the bracket or the plan of who plays whom. The plugin as a whole takes the teams or players you give Claude and returns a tournament bracket to print.